**Getting a 403 from the add-workspace-member call. Any endpoint-specific cause to check for?**

Yes, one is defined. Create Workspace Member, the beta Claude API endpoint that adds a user to a Workspace through `POST /v1/organizations/workspaces/{workspace_id}/members`, can fail with the error code `sandbox_egress_restricted`, and that code is paired with HTTP status 403.

The status alone won't confirm it, so parse the response body and look at `error.details.error_code`. A value of `sandbox_egress_restricted` identifies this error. The endpoint's other specific code, `workspace_member_limit_exceeded`, uses status 400 instead, so it is not the explanation for a 403. General HTTP errors, which any method of the API can return, remain possible as well.